**Troubleshooting: 400 validation errors with a Managed Agents advisor**

These entries cover the `advisor` setting of a `multiagent_20261001` block in Claude Managed Agents (beta, header `managed-agents-2026-04-01`; advisors are unavailable on Amazon Bedrock). The advisor is a model that the session's primary thread consults for guidance mid-turn.

**Saving the agent or creating a session is rejected because of the model pairing.**
The advisor model is below the minimum capability level, or the agent's model is more capable than its advisor. Pick a pair from the advisor tool's model compatibility table; two models of equal capability are allowed. The check runs on save and again on session creation. A pairing that turns out invalid later, when a consultation starts, shows up differently: that one consultation fails while the session continues.

**A `predefined_agents` list is rejected while the advisor is enabled.**
Look for an agent literally named `anthropic.advisor` in `subagents.predefined_agents` or `workflows.predefined_agents`, the lists of existing agents available for delegation and for workflow runs. An enabled advisor reserves that name, so neither list may hold such an agent. The advisor itself can't go in these lists either. It is configured only in its own setting:

```json
"advisor": { "type": "enabled", "model": "claude-opus-5-6" }
```

**An event that your client sends is rejected.**
Check whether it contains a `redacted` block. Some advisor models deliver their advice to clients as the placeholder `[{"type": "redacted"}]`, and code that copies received content into an outgoing event would send it back. Clients can't send `redacted` blocks, so leave them out of outgoing events.

On the receiving side, accept both `text` and `redacted` blocks, because a model's policy on readable advice can change without any change to the API. The advisor's thinking is never surfaced under either policy.